**Update a Memory (Claude API, beta)**

Update a Memory is the beta Claude API endpoint that modifies one existing memory inside a memory store. It is called as:

```
POST /v1/memory_stores/{memory_store_id}/memories/{memory_id}
```

Two string path parameters locate the target. `memory_store_id` names the memory store that holds the memory and has the form `memstore_...`. `memory_id` names the memory being updated and has the form `mem_...`. The HTTP method is POST, and both IDs belong in the URL rather than in the JSON request body.